**`"updates"` compared with `"summarized"`**

`"updates"` and `"summarized"` are two values of `thinking.display`, which sets the text in the thinking blocks of a Claude Messages API response. They differ in the reasoning blocks. With `"updates"`, reasoning blocks are empty and progress update blocks hold summary text, and the request needs the beta header `thinking-display-updates-2026-08-18`. With `"summarized"`, which needs no beta header, both kinds of block hold summary text and nothing tells a progress update from reasoning.

```json
"thinking": {"type": "adaptive", "display": "updates"}
```